A revenue operations lead is rolling out a sales plugin to two offices. One office schedules meetings with Google's tools and the other with Microsoft's, so she needs to know whether both groups can link their schedules.

The Common Room plugin, a partner-built plugin in the anthropics/knowledge-work-plugins repository, names a tool for each office. Its Calendar connector category is written in plugin files as the placeholder `~~calendar`, which stands for whichever calendar tool the user connects. The included server for that category is Google Calendar (via MCP). Outlook / Microsoft 365 Calendar is listed as another option and is not an included server.

For her rollout, the first office can use the included Google Calendar server. The second office would install a compatible calendar MCP server for Outlook / Microsoft 365 Calendar and make sure that it is authenticated. The calendar connector is entirely optional for either group.